**Our company manages Claude Code. One MCP server shows as blocked by policy, and another doesn't show up anywhere. Are these the same problem?**

They may both come from your organization, but they surface differently. `✘ Blocked by enterprise managed policy` appears when one of your organization's policies refuses an MCP (Model Context Protocol) server. Your administrator can tell you which policy is responsible.

The missing server could be the other case. If an allowlist, a denylist, or some other restriction in managed MCP configuration blocks a server, Claude Code hides it from `claude mcp list` and from `claude mcp get`, so you never see the blocked status for it. Mention both servers when you ask your administrator.